A freelance developer has been hired to add Zoom features to a client's booking site. He has two days to send a proposal and no time to read all of Zoom's documentation before he can say which part of Zoom to build on.

The `start` skill in the Zoom plugin for Claude, found in anthropics/knowledge-work-plugins, is written for his position. Its description names three uses: choosing the right Zoom surface (the Zoom product or interface an integration is built on), shaping the architecture, and routing into the correct implementation skill, all "without reading the whole Zoom doc set first." An implementation skill is one of the plugin's more specific workflows, such as `build-zoom-meeting-app`. He runs `/start`, explains what the booking site needs, and works from the direction it gives him when drafting the proposal.